**Q: If the Claude Security plugin's attack surface analysis turns up something serious, I assume it won't go and notify anyone or post it somewhere by itself? Telling people would be up to me?**

Yes, disclosure is yours to do. The agents that run the attack surface analysis in the Claude Security plugin for Claude Code are told to publish nothing and to report nothing. The analysis writes its results as files in `CLAUDE-SECURITY-<timestamp>/`, in the folder where you started Claude Code, with `CLAUDE-SECURITY-RESULTS.md` as the report to read. Whether to disclose a finding, and to whom, is left to you.